Fatima is writing a delivery-dispatch helper. Her weather function works, but she has been pasting its output into an ordinary chat message, with nothing marking which request it answers.

The Claude API has a block for this. Each `tool_use` block, which is Claude's request to run a tool, is answered with a `tool_result` block. Its `tool_use_id` is the `id` of the `tool_use` block being answered. In Python, as the Claude Cookbook does it for Claude Sonnet 5.5 (`claude-sonnet-5-5`):

```python
tool_results.append(
    {
        "type": "tool_result",
        "tool_use_id": tool_use_block.id,
        "content": json.dumps(tool_result),
    }
)
```

Here `tool_result` is her function's return value, such as `{"temperature": 65, "condition": "Rainy"}`, and `json.dumps` serializes it (the script needs `import json`). Once every block in the turn has a result, they go back together with `full_conversation.append({"role": "user", "content": tool_results})`.